# Design Note: Who Paid for Session State in MCP

SEP-2575, "Make MCP Stateless", created on 2025-06-18, began from how the Model Context Protocol (MCP) worked at that date. The protocol was stateful by default, because the specification mandated an initialization handshake. Session state was established between client and server during that handshake and persisted for the duration of the connection.

The proposal traced its complaints to one core problem: a server could understand a later request only by retaining session state from earlier ones. Modern cloud-native systems are designed the opposite way, favoring stateless services because they are resilient and scale well.

Developers on both ends of the connection carried the cost.

* **Server authors** had to implement the full life cycle of per-client session state, from creation through management to eventual garbage collection. Bugs and memory leaks commonly arose here.
* **Client authors** had to write complex code that managed a persistent connection, survived network failures and handled reconnections. After a disconnect, that code also had to resynchronize state.

SEP-2575 did not assume that every exchange can be fully stateless. For cases in which that is not practical, its design principles say that references to state should be passed in every request. Stateful logic and long-lived streaming connections rank below that option. Their complexity should be accepted only when a critical use case has no simpler alternative.

Because SEP-2575 has reached Final status and stands as a historical record, this note describes the reasoning as accepted. Current obligations for MCP clients and servers are defined by the current specification and its changelog.